A protein biochemist measures how much light her samples absorb at a chosen wavelength and wants to save the readings so that the units are unambiguous.

Her UV-Vis data fits the spectrophotometry schema of the Allotrope Simple Model (ASM), a JSON-based standard for laboratory instrument data. The ASM schema overview in the instrument-data-to-allotrope skill, part of Anthropic's bio-research plugin, names the schema as `spectrophotometry/REC/2024/06/spectrophotometry.schema.json` and lists five key fields:

- `absorbance`, which is dimensionless
- `wavelength`, in nm
- `transmittance`, as a percentage
- `pathlength`, in cm
- `concentration`, with units

She therefore records wavelength in nanometers and pathlength in centimeters, treats absorbance as dimensionless, and states the unit alongside any concentration she reports.